**Questions and answers: CloudTrail and permissions for webhooks and memory stores on Claude Platform on AWS**

Claude Platform on AWS assigns each API route an IAM action in the `aws-external-anthropic` namespace and a CloudTrail event type, either Management or Data.

**Someone regenerated a webhook's signing secret. Where is the call logged, and what allowed it?**
It is a Management event, like all webhook calls. The route `POST /v1/webhooks/{id}/regenerate_signing_secret` requires `RotateWebhookSecret`. Holding `UpdateWebhook` is not enough, because that action maps to `POST /v1/webhooks/{id}`.

**Which actions cover the remaining webhook routes?**
`ListWebhooks` authorizes `GET /v1/webhooks`, and `GetWebhook` authorizes `GET /v1/webhooks/{id}`. Creation through `POST /v1/webhooks` needs `CreateWebhook`, and `DELETE /v1/webhooks/{id}` needs `DeleteWebhook`.

**A memory store was deleted. Is that also a Management event?**
No. Memory store routes are Data events, deletion included. The call was `DELETE /v1/memory_stores/{id}`, authorized by `DeleteMemoryStore`.

**What are the other store-level actions?**
`CreateMemoryStore` goes with `POST /v1/memory_stores` and `ListMemoryStores` with `GET /v1/memory_stores`. For one store at `/v1/memory_stores/{id}`, a `GET` uses `GetMemoryStore` and a `POST` uses `UpdateMemoryStore`. Archiving through `POST /v1/memory_stores/{id}/archive` uses `ArchiveMemoryStore`.

**How do vaults, sessions and environments divide up?**
Vault routes join webhooks as Management events, and that includes the credential routes under `/v1/vaults/{id}/credentials`. Session and environment routes join memory stores as Data events.